A hobbyist running a family-history site works out on a napkin that his record-summarizing task on the Claude API will get faster with a smaller model and with census data loaded ahead of time. His arithmetic uses this equation:

task time = calls × time to first token + output tokens ÷ output speed + everything else

The equation is a first-order approximation. It sets the order in which to examine changes, not the verdict on whether they work. Both of his ideas can backfire: a smaller model can finish later, and a prefetch (fetching data before it is requested) can delay the first token. Effects like these show up only in measurement. He should time the current setup beside each change, on the same tasks and from the same client in one run, and check quality with an eval.